**Prompting Claude to use the research tool**

Research, Claude's multi-search investigation feature for paid plans (Pro, Max, Team, Enterprise), can be invoked explicitly with a prompt. If Research is enabled but Claude doesn't seem to be researching, the user can steer it by writing "Claude, please use the research tool to…" and finishing the sentence with the task. One example is "Claude, please use the research tool to plan a team offsite." Web search must also be on for Research to function.